**Q: Calling the Claude API directly. Which models accept an effort change mid-conversation?**

Ten models support per-message effort on the Claude API, all in beta through the Messages API. The feature lets a `role: "system"` message carrying `output_config.effort` set the level for later turns. Grouped by family, the models are:

- **Fable:** Claude Fable 5.2 and Claude Fable 5.1
- **Mythos:** Claude Mythos 5.2 and Claude Mythos 5.1
- **Opus:** Claude Opus 5.6, Claude Opus 5.5 and Claude Opus 5
- **Sonnet:** Claude Sonnet 5.6 and Claude Sonnet 5.5
- **Haiku:** Claude Haiku 5.5

Send the `mid-conversation-output-config-2026-07-01` beta header with each of them. A model without the feature, such as Claude Fable 5, returns a 400 error: `output_config.effort requires a model that supports per-turn effort; this model does not`.